Every later thinking block becomes invalid when an application, talking to a Claude model that runs the preserved-thinking check, goes back and swaps a large tool result for a one-line extract. The check compares the conversation as sent, and an earlier turn has changed. No workaround exists according to the preserved-thinking migration guide. A Claude API agent that tidies its history this way after finishing, say, a file-exploration phase is doing client-side pruning.